An automatic control in claude.ai Security posture is a recommended setting or practice whose result comes from an automatic check. The check compares the control's current value with its recommended value. `sso_enabled` is one example of this kind. There is an exception: the check decides the result unless an attestation is in effect, an attestation being a person's recorded statement of how the organization stands on the control.